A production planner asks Claude how the plant did yesterday, gets a few short paragraphs back, and wonders where the tables went.

With the `daily-production-report` skill in Claude for Manufacturing, the morning report is written to a file and the reply is its summary. The full HTML page is saved as `report-output/morning-report.html`, one file saved over the last run's, with the site and production day in its title. The reply names that path and runs to about 150 words, 200 at most.

Two cases differ. If Claude has no way to write a file, it prints the full page in the reply instead. If the planner picks or skips sections, for example by asking for downtime only, that request is not the whole report, and the chosen sections go in the reply in full.